**The life of an email domain in the Claude Compliance API activity feed**

The Claude Compliance API lists activities for the authenticated tenant at `GET /v1/compliance/activities`. Each item in the response's `data` array is an activity object whose shape depends on its type. Three types follow an email domain as it joins and leaves an organization.

The first is `org_domain_add_initiated` (object `OrgDomainAddInitiated`), recorded when domain verification is initiated. Its schema has no `domain` field, so the start of verification cannot be tied to a domain name through that field.

Verification itself appears as `org_domain_verified` (object `OrgDomainVerified`). Here a `domain` field holds the email domain that was verified for the organization, such as "example.com". The field is optional and nullable, which means that a reader has to accept both an absent key and a `null` value.

Removal is logged as `org_domain_removed` (object `OrgDomainRemoved`). It has the same optional, nullable `domain` field, this time naming the email domain taken off the organization.

All three objects share a common set of fields with the activities for directory sync, discoverability, single sign-on enforcement and routing, and Microsoft Entra tenant linking:

- `type` is optional and defaults to the activity's own name, for example `org_domain_removed`.
- `actor` is required. It is an `APIActor`, a `UserActor`, an `UnauthenticatedUserActor` or one of 9 more actor types.
- `id` and `created_at` are optional strings.
- `organization_id` and `organization_uuid` are optional strings that can also be `null`.

In these three domain activities, `actor` is the only field that is not marked optional. For `org_domain_add_initiated`, the common fields are the entire record.